Before the winter holidays, Tomás, who manages marketing for a regional garden center, needs an email about the store's seasonal stock. The garden center has not yet settled its discounts or sale dates, and he does not want a draft that invents a percentage off or warns customers that time is running out.

His need matches campaign-html-template, one of the skills in the Email Template Design – Automations.app plugin on the Claude marketplace. As the listing describes it, the skill creates responsive templates for announcement, launch, promotion, seasonal and holiday emails, and it does so "without fabricating offers, dates or urgency." For Tomás, that means a holiday template built without made-up deals or deadlines, and the real offer and dates are his to supply once the store decides them.